Two engineers at a game studio compared notes in mid-June 2026. One had tried Claude Code on the studio's Claude Enterprise plan months earlier; the other had never opened it or Claude Cowork. Both wondered who would get the free usage they had heard about, and what set it off.

Only the second engineer could qualify. Under the Claude Enterprise per-seat activation credits promotion, announced on June 2, 2026, an eligible user on a usage-based Claude Enterprise plan received $1,000 in usage credits on sending their first Claude Code or Claude Cowork message. The condition was that the user had not used either product on a Claude Enterprise plan before. Earlier use of just one of the two was enough to rule someone out. For the newcomer, provided she was otherwise eligible, the trigger was simply that first message.